The cost script for a chemistry homework helper skips any exchange in which Claude declined to answer. Its author reasoned that a turned-down question produces nothing worth paying for, so those rows count as zero.

The assumption is unsafe. On the Claude API, a declined request comes back with `stop_reason: "refusal"`, and some of these refusals are billed. Zeroing them all can understate the app's spend, and token counts alone will not reveal the problem.

The fix starts with counting. Record the `stop_reason` of each response and compute the fraction equal to `"refusal"`. If refusals are a meaningful share of the helper's responses, size their cost as a separate line item in the cost profile. Because only some refusals are billed, check Anthropic's current documentation on the `refusal` stop reason to learn which ones before attaching a figure.